To shut down a Claude Enterprise MCP tunnel stack on Helm as part of removing the tunnel, let the pods disappear before uninstalling. Set the replica count to 0, wait for deletion of the gateway pods, and chain the uninstall with `&&` so that it runs only after a successful wait:

```bash
kubectl -n mcp-tunnel scale deployment/mcp-tunnel --replicas=0
kubectl -n mcp-tunnel wait --for=delete pod --timeout=330s \
  -l app.kubernetes.io/instance=mcp-tunnel,app.kubernetes.io/component=gateway &&
  helm uninstall mcp-tunnel -n mcp-tunnel
```

These lines assume the install name `mcp-tunnel`. Should the 330-second timeout expire, run `kubectl -n mcp-tunnel get pods` and check for a stuck pod before retrying.